A teacher's idea of a good classroom handout has to be put into words that an AI model can act on. Spelling out what good looks like, through clear and specific prompting, is the skill that does this translation. Claude Academy's "AI Fluency for K-12 Educators" course calls that skill Description. It is the prompting side of the Description-Discernment loop, in which a person describes, the model responds, and the person judges the result before describing again.